**Shipping a new release of a directory plugin**

To get an updated organization plugin to users of Claude Desktop on 3P, an administrator works in the plugin's folder under the system-wide `org-plugins/` directory and takes two steps. First, update the plugin's files with the new content. Second, signal the update by giving the plugin a different version string. The change then reaches each user at their next launch of the app. That string is the `version` value in the plugin's `version.json` file, which has this form:

```json
{"version": "1.2.3"}
```